**Beta status of client-side refusal fallback, platform by platform**

Client-side refusal fallback, the Claude SDK middleware that retries a refused request on another model, is in beta on every platform that supports it:

- Claude API
- Amazon Bedrock
- Amazon Bedrock (bedrock-runtime)
- Claude Platform on AWS
- Claude Models on Google Cloud (Anthropic managed)
- Claude Models on Google Cloud (Google managed)
- Microsoft Foundry